# Comparing the Column Checks in /explore-data

The `/explore-data` skill, part of the data plugin in Anthropic's knowledge-work-plugins repository, profiles a table or file column by column. It first labels every column as one of seven types: Identifier (keys and entity IDs), Dimension (categories for grouping or filtering), Metric (quantities to measure), Temporal (dates and timestamps), Text (free-form fields), Boolean (true/false flags) or Structural (JSON, arrays, nested structures).

Some checks apply to every column. These are the null count and null rate, the distinct count, the cardinality ratio (distinct values divided by total), the top 5-10 most common values with their frequencies, and the bottom 5 least common values, which are examined to spot anomalies.

Further checks vary with the kind of column:

| Kind of column | Additional checks |
|---|---|
| Numeric (metrics) | min, max, mean, median (p50); standard deviation; percentiles p1, p5, p25, p75, p95, p99; zero count; negative count if negatives are unexpected |
| String (dimensions, text) | min, max and average length; empty string count; pattern analysis of whether values follow a format; case consistency (all upper, all lower, mixed); leading/trailing whitespace count |
| Date/timestamp | min and max date; null dates; future dates if unexpected; distribution by month or week; gaps in the time series |
| Boolean | true count, false count, null count; true rate |

Two of these checks carry a condition. The negative count for numeric columns and the future-date check for date columns are both marked "if unexpected". Dimension and Text columns, although classified separately, share the same set of string checks.